**Q: I'm the admin for our Claude Code rollout. Where do I define what it is and isn't allowed to do for our developers?**

Set permission rules in managed settings. That is how an administrator controls what Claude Code is allowed to do in an organization, and reviewing those security settings is one of the steps to take once you've chosen a deployment option and configured access for your team.

Permission rules are distinct from provider limits. If you also want to restrict which API providers a managed machine may use, that is a separate control: the `allowedProviders` key in endpoint-managed settings, which requires Claude Code v2.1.285 or later.